**Q: To pick up where I left off in Saga, the agent has to list projects, then epics, then tasks one call at a time, right?**

No. Saga — Project Tracker for AI Agents, an MCP server plugin in the Claude marketplace, has a tool named `tracker_dashboard` that does this job in a single call. That one call returns a full overview of the project along with a natural language summary. The listing presents it as the way to resume work, saying that one `tracker_dashboard` call "gives full project context to resume work." Separate listing tools such as `project_list`, `epic_list` and `task_list` do exist in Saga, but the overview needed to resume comes from the dashboard call.